**How does the K-12 check-for-understanding skill title and format its slide deck?**

Anthropic's k12-check-for-understanding skill, part of the k12-teacher-skills repository, tells Claude to create the deck from the Slides type and use the check's topic as the deck's title. For writing and formatting, it then has Claude follow the Slides type's own instructions. The skill's HTML styles and templates in `references/output.md` are reserved for the file path and do not shape the deck. A check on comparing fractions, for example, would get that topic as its title, and Claude would write and format the deck as the Slides type directs.